If the danger in a Claude API agent is that it keeps calling tools and never wraps up, limit the number of calls instead of tokens or seconds. The enforced half of that limit lives in the application's code and is invisible to the model: it is the cap on calls per task. The visible half is a warning that the model can read and respond to but that enforces nothing, known as the last-call message.